Claude Platform on AWS produces a bill in four steps, all performed by Anthropic. First, token usage is rated in USD at the standard per-model, per-feature rates, which match the Claude model pricing table. Second, any negotiated discount is applied. Third, the result is converted to Claude Consumption Units (CCUs) at $0.01 USD per CCU. Fourth, the CCU quantity is reported to AWS Marketplace every hour. What appears on the AWS bill is a single CCU line item.